Home and mobile connections can often get a new address with no warning, so an entry that works today may stop matching later. Gaps also appear when a network is left out. Gather the public addresses, both IPv4 and IPv6, of every VPN, proxy, office, CI system, and data center, plus the workers behind any self-hosted sandboxes. Listing all of them first is how a Claude Platform or Claude Enterprise organization avoids locking itself out when it enables the IP allowlist (beta).